A solar installer's quoting tool uses five agents, one of them a throwaway experiment. The developer wants the four real ones reviewed and plans to "just click through the setup to see the screens" before telling the person who owns the budget.

Clicking through has consequences. In self-hosted Claude Managed Agents, risk detection is turned on like this, by someone with the `admin` role:

1. In the console on your server, select **Risk detection** and click **Turn on risk detection**.
2. Uncheck any agents that you want to leave out, here the experiment.
3. Click **Turn on for all agents**.

The first check starts immediately after that last click. It sends the content of recent sessions to your inference provider, and the calls are billed to you. The developer should talk to the budget owner before step 3, and the risk detection pricing page shows what checks cost.